**`/goal` in Claude Code**

`/goal [condition|clear]` is a Claude Code command that gives the session a goal, which is a condition that Claude works toward. Once the goal is set, Claude keeps working across turns until the condition is met or the goal clears for another reason. The condition is the text typed after the command name:

```
/goal all tests in the project pass
```

Typing `/goal` alone sets nothing new. It displays the current goal, or the goal that was most recently met.